A planner at a small town council handles road data, sends crews out to check assets, and writes summaries for committee meetings. She would like to do all of this by typing ordinary sentences to Claude. The Claude marketplace lists a plugin for that purpose called GIS Cloud. GIS stands for geographic information system, software for working with maps and location data. The listing describes the plugin as a way to "Run your entire GIS workflow in plain language: maps, data, analysis, field apps, and reports." Those five areas match her work: building maps, handling the underlying data, analyzing it, setting up apps for people in the field, and producing reports. She finds the GIS Cloud page among the plugins in the Claude marketplace, where an "Add to Claude" link opens in a new tab.